Allowing or blocking requests in the sessions that can use a Claude Tag Bundle is the job of that Bundle's network rules. Each such rule is called a Bundle Domain. In the Claude API, where Claude Tag's organization endpoints are in beta, one of these rules comes back from Get Bundle Domain as an object named `BetaClaudeTagBundleDomain`.